**Claude Opus 5: thinking on by default**

Claude Opus 5 thinks by default in the Claude API. A request that omits the `thinking` parameter runs adaptive thinking, exactly as if it had sent `thinking: { type: "adaptive" }`. This is a change from Opus 4.8 and Opus 4.7, where leaving the parameter out meant that the model did no thinking.